Plugin authors sometimes want their own data, such as a catalog ID or entitlement fields, stored in the manifest of a Claude Code plugin. The manifest, `.claude-plugin/plugin.json`, has a place for this: an object with no fixed shape whose values are never read by Claude Code. Put such values under the `metadata` key.

```json
{ "name": "deploy-tools", "metadata": { "catalogId": "cat-123" } }
```